**I'm new to this. When I give Claude a tool, does Anthropic run it or do I?**

That depends on which of two kinds of tool it is. In the beta Claude Messages API, the optional `tools` body parameter is an array of definitions for tools the model may use, and these are either client tools or server tools.

With a client tool, running it is your job. The model may return a `tool_use` content block containing the input it generated, you execute the tool with that input, and you can optionally send the outcome back in a `tool_result` content block.

Server tools, such as the web search tool, are different: each one has its own behavior, so don't assume that the client-tool steps describe them.